**Which rows are skipped and which are failed**

An Activity Feed export may mix Access Transparency events with unrelated activity types. The unrelated rows do no harm when you verify the file against the transparency log (beta), since they are passed over. Malformed events are another matter. A missing `type`, an unknown variant of an Access Transparency type, a repeated field name, or a non-string value in a documented field prevents the log entry (the leaf) from being rebuilt. `axt-verify` fails such an event with exit status `1`, and the skipping of other types is the behavior of its `events FILE` command.